Did the prompt cache get a hit? For a Claude API call made with the C# SDK, the response's usage data answers that question. It holds a token figure for cache creation and another for cache reads, and a developer verifies hits by inspecting them. The properties are `response.Usage.CacheCreationInputTokens` and `response.Usage.CacheReadInputTokens`.

```csharp
Console.WriteLine(
    $"creation: {response.Usage.CacheCreationInputTokens}, read: {response.Usage.CacheReadInputTokens}");
```